**Telling blocked developers where to ask for more budget**

An administrator who wants developers to see instructions at the moment they hit a spend cap can rely on Claude Code to pass them along. When a Claude apps gateway rejects a request because a cap has been exceeded, it answers with status `429`, and Claude Code shows that message to the developer. Any custom wording, such as a link for requesting an increase, appears there too. The gateway setting that holds this wording is `admin.blocked_message`.